Job seekers stare at a frozen screen while a résumé builder waits for Claude to fill in its document tool. The developer would like a live character counter but fears that touching the incoming pieces means rebuilding the arguments by hand too.

It does not. In streamed tool use on the Claude Messages API, reacting to fragments and assembling them are separate concerns. An app can respond to each fragment as it arrives and leave assembly to the SDK's accumulator helper, where one exists. In the Python SDK, with `request` holding the model, tools and messages:

```python
received = 0
with client.messages.stream(**request) as stream:
    for event in stream:
        if event.type == "input_json":
            received += len(event.partial_json)
            print(received)
    final_message = stream.get_final_message()
```

Setting `eager_input_streaming` to `True` on the tool enables fine-grained tool streaming, so fragments are not buffered. They are also unvalidated, and the input might be partial or invalid JSON.